How a person is nominated for a role in the Model Context Protocol (MCP) project, what sponsorship they need, what timeline the review follows and what counts as inactivity are all defined for each role in one place. A contributor who hopes to become an MCP Maintainer, for example, finds those rules in the Advancement Process of the Contributor Ladder, which is the project's canonical definition of its roles.